A ticketing startup's engineer is about to provision a tunnel from a cloud VM. She has minted an identity token on the host and wants to confirm that the inputs line up before she runs anything.

For MCP tunnels on Claude Platform (research preview) with programmatic access, the setup component authenticates through Workload Identity Federation. It takes the federation rule ID, the organization ID, and an OIDC JWT from the host's identity provider:

```bash
export ANTHROPIC_FEDERATION_RULE_ID=fdrl_...
export ANTHROPIC_ORGANIZATION_ID=00000000-0000-0000-0000-000000000000
export ANTHROPIC_IDENTITY_TOKEN=...   # OIDC JWT from this host's identity provider
docker compose run --rm setup
```

The audience deserves a careful check. The federation rule's audience must match the audience she requested when minting the token. Registering the issuer, setting the rule's subject and minting the token follow the Workload Identity Federation guide for her provider.